A site reliability engineer at a travel company added an extra beta value to a Slack attachment some time ago, and the API has now stopped accepting it. He worries that removing it will tear down the attachment. For the Anthropic Terraform provider's `anthropic_beta_claude_tag_bundle_target` resource, which attaches one Bundle to one Slack channel or workspace, the `betas` argument lists extra values for the `anthropic-beta` header. Changing only that list updates the resource in place, unlike `bundle_id` or `type`, whose changes destroy and re-create it.

For a value the API no longer accepts, the documented fix has two steps. He corrects the `betas` list, then runs:

```shell
terraform apply -refresh=false
```